**Q: `WorkspaceRateLimitType` in the Claude API: what is it, and what values does it take?**

`WorkspaceRateLimitType` is the rate limiter type in the Claude API's workspace rate limits. Anthropic's API reference writes its definition this way:

```
WorkspaceRateLimitType = "fast_itpmca" or "fast_otpm" or "input_tokens_per_minute" or 6 more
```

Its values therefore include `fast_itpmca`, `fast_otpm` and `input_tokens_per_minute`, along with six more. One of the others is `input_tokens_per_minute_cache_aware`. The two input-token types differ in how they treat cache reads: `input_tokens_per_minute` counts every input token, cache reads included, while `input_tokens_per_minute_cache_aware` does not count cache reads.